**A long document-review session on a model that cannot switch per message**

Reviewing a lengthy contract over many turns benefits from prompt caching, where earlier prefixes are reused. If the Claude model in use has no per-message effort support, commit to one effort level on the first request and repeat it throughout. Switching midway can invalidate those cached prefixes, because the request-wide setting influences how the prompt is rendered. In the Messages API, the field to hold steady is the top-level `output_config.effort`.